**Q: If the script that starts a sandbox fails in the OpenShell demo for Claude Managed Agents, the job gets picked up again automatically, right?**

No. In the NVIDIA OpenShell self-hosted sandbox demo (`managed-agents/self-hosted-sandboxes/openshell` in anthropics/claude-quickstarts), the host runs `ant beta:worker poll`, which claims work items from the environment's queue and runs the host script `on-work.sh` once for each claimed item. When `on-work.sh` exits non-zero, the poller stops that work item, and nothing retries it.

Typical causes are a missing OpenShell gateway (the local service that creates sandboxes and keeps their policies and logs), an image the gateway cannot find, and a policy that OpenShell rejects.